An events coordinator, Hyun-woo, wants a room booked for each session of the spring workshop. The company's MCP server could get a search function for agendas, but then Claude would have to work out which of many agendas he means, and he already knows.

Data that a person should be able to attach fits best as an MCP resource, which is read-only data such as a document. When the person knows which data Claude needs, picking it from a menu is quicker than describing or pasting it. The developers add each agenda as a resource. In the Claude app, Hyun-woo picks the spring workshop agenda from a menu and writes, "Book a room for each session." The agenda arrives with the message, so Claude reads the session times and books the rooms. In Claude Code he would type `@` instead.